Anthropic's `k12-lesson-differentiation` skill, which adapts an existing lesson into below, at and above proficiency-level versions, gives grade-band guidance in its English language arts reference. For grades K–2 it notes that phonics or decoding gaps are possible, especially if the student is receiving Tier 2 support. Comprehension scaffolds remain appropriate in this band, but the reference says to treat them as concurrent supports and not as root-cause interventions.